**Attaching an uploaded skill to a request**

After you upload a custom skill (your own package of instructions and files for Claude), a message request gets access to it by describing it in a small dictionary: its type is `"custom"`, its ID is `skill.id` from the upload, and its version is `"latest"`. That dictionary sits in a list under the key `"skills"`. In the Anthropic Python SDK, following the Claude Cookbook's October 15, 2025 custom Skills tutorial, the whole structure is passed to the beta call `client.beta.messages.create` as `container`.

```python
skill_entry = {"type": "custom", "skill_id": skill.id, "version": "latest"}

response = client.beta.messages.create(
    container={"skills": [skill_entry]},
    # ... rest of message parameters
)
```